Dana runs training for a retail chain. Someone left an outdated remark under one of her recorded Zoom videos, and it keeps confusing new hires. She asks an engineer for a small tool that shows the remarks on a video and removes a chosen one.

The Zoom Clips API covers this with the two operations under its Comment tag, as listed in the Clips reference of the partner-built Zoom plugin for Claude:

```
GET    /clips/{clipId}/comments               Listclipcomments
DELETE /clips/{clipId}/comments/{commentId}   Deleteacomment
```

`Listclipcomments` lists a clip's comments and needs the clip's identifier in the path. `Deleteacomment` deletes a comment and needs two identifiers, `{clipId}` and `{commentId}`. The capitalization of both operation IDs is as written: only the first letter is uppercase. The engineer should confirm each operation's scopes on its Zoom API Hub page before building the tool.